**List Memories (Amazon Bedrock beta API)**

List Memories is an operation of the Memories (Amazon Bedrock) beta API that lists the memories held in a memory store. It is a GET request, and it shares its path with Create a Memory, which uses POST on that path instead. The `{memory_store_id}` placeholder identifies the store whose memories are listed.

```
GET /anthropic/v1/memory_stores/{memory_store_id}/memories
```